Rosa runs a small consultancy, and a client has asked her to build an AI agent on the Atomic Agents framework. She knows which framework she has to use, but she wants help that covers the development process as a whole and is made for that framework in particular.

The Claude marketplace, the part of claude.com where plugins are listed, has an entry that matches her need. The plugin is called Atomic Agents, after the framework, and its page is at claude.com/marketplace/plugins/atomic-agents. The listing describes it as a "Comprehensive development workflow for building AI agents with the Atomic Agents framework." It fits Rosa's job because its subject is that framework. To get it, she opens that page, which carries the option to install the plugin.